Owner status gives no bypass once manual Claude Tag edits are restricted in a Claude Enterprise organization. Even the owner who enabled the restriction is refused by claude.ai and Slack when attempting one of the covered changes, such as changing the model or disconnecting a Slack workspace. An owner can still turn the restriction off in claude.ai. The setting that treats owners like other people here is Claude Tag read-only mode, which accompanies the beta Claude Tag API.